Whether to lead on a market trend, follow it quickly, monitor it or ignore it has no single answer for every company. The choice turns on how quickly the trend is moving, what resources are available, who the customers are, and where the company stands against competitors. Those are the deciding conditions stated in competitive-brief, a skill in the product-management plugin that Anthropic publishes on GitHub.